**Restoring or halting organization event deliveries**

After Anthropic disables your organization webhook endpoint, for instance because it returned a redirect, you can bring it back yourself with an Admin API update. The same update revives an endpoint that you switched off. For the opposite goal, halting deliveries, there are two options: delete the endpoint, or update it with `"state": "disabled"`. In this Claude API beta feature, re-enabling means posting the following `state` value to `/v1/organizations/webhooks/{webhook_endpoint_id}`:

```json
{"state": "enabled"}
```